Four different controllers in a ferry-timetable site each hold their own copy of the prompt and model name for a coding helper. The developer wants a single definition.

Claude Managed Agents stores that as a reusable, versioned agent. In PHP SDK 1.0.0+, `$client->beta->agents->create()` takes `name:`, `model:`, `system:` (the system prompt) and `tools:`, an array that can hold the agent toolset:

```php
$agent = $client->beta->agents->create(
    name: 'Coding Assistant',
    model: 'claude-opus-5-6',
    system: 'You are a helpful coding assistant.',
    tools: [
        BetaManagedAgentsAgentToolset20260401Params::with(
            defaultConfig: BetaManagedAgentsAgentToolsetDefaultConfigParams::with(
                permissionPolicy: BetaManagedAgentsAutoPolicy::with(),
            ),
            configs: [
                BetaManagedAgentsWebFetchToolConfigParams::with(enabled: false),
                BetaManagedAgentsWebSearchToolConfigParams::with(enabled: false),
            ],
        ),
    ],
);
```

The classes come from `Anthropic\Beta\Agents`. Run this once during setup rather than in the request path, and store `$agent->id` for later sessions. Under this `auto` policy a call can pause for approval; unattended runs answer `deny`.